**Phished connector: create tools for configuration**

The Phished connector for Claude, found in the Claude Marketplace on claude.com, includes tools that create configuration in a Phished tenant, which is the user's own Phished environment. Four tools fall into this group:

- `create-domain`
- `create-smtp-profile`
- `create-sso-configuration`
- `create-allow-block-list-entry`

Between them they cover domains, SMTP profiles, SSO configurations and entries on the allow/block list.